**Before I assemble a pile of individual permissions for our custom sandbox worker on Google Cloud: is there one grant that covers everything?**

Yes. On Claude Models on Google Cloud (Anthropic managed), grant `roles/claude.user` on the project to the Google Cloud identity that your worker uses. That role includes every permission a Claude Managed Agents self-hosted worker (beta) needs.

The grant comes with a warning. The worker is the process that runs the agent's tool calls on your infrastructure, and it also holds these Google Cloud credentials so that it can call the Environments Work endpoints. Keep the credentials out of reach of the tool calls, so that a command the agent requests can't get at them.